A spreadsheet of trial-and-error notes is how the lead engineer on a podcast show-notes generator tracks who can do what with Claude in the team's Google Cloud project. The app uses Claude Models on Google Cloud (Anthropic managed), the offering in which Anthropic operates the Claude API.

That offering has its own IAM reference, titled "IAM permissions for Claude Models on Google Cloud (Anthropic managed)", which can replace the guesswork. It covers three things: permissions, roles, and audit log types. The roles that grant access to the offering are `roles/claude.admin`, `roles/claude.user`, and `roles/claude.viewer`, and the engineer can look them up there alongside the permissions.

The reference applies to the Anthropic managed offering. Claude Models on Google Cloud (Google managed), which Google operates as part of Agent Platform, uses Agent Platform IAM roles, and access to each offering is granted separately.